Jonas keeps Claude Code in a narrow pane at the bottom of his editor, only a few lines tall. He has finished many background sessions today and expects them to push the active ones off the screen, yet he sees just a handful plus a line reading something like `… 12 more`.

Agent view, the research-preview screen opened with `claude agents`, gives priority to live work. The `Completed` group fills only the vertical space left after the live groups, and completed sessions that don't fit on screen fold into a `… N more` row. On a short terminal like Jonas's pane, the header also compacts to a single summary line, so sessions that are working or need input stay visible. The folded sessions haven't been deleted; they simply don't fit in the space available.